An app that displays Claude's first reply to a packing question may have nothing final to display, because Claude may have stopped to request a weather tool. The Claude Messages API signals this with `"stop_reason": "tool_use"`, and the right reaction is to send the tool's result in a new request. Seeing `"stop_reason": "end_turn"` instead tells the app that the loop of tool requests and results is over. Bear in mind that `stop_reason` can hold values other than this pair.